**How to start using Clear Street Studio in Claude**

The Clear Street Studio connector, found in the Claude marketplace, lets a person question Claude in ordinary language about their Clear Street portfolio and activity rather than pull reports. Getting to a first answer takes four steps.

1. **Have a Clear Street Studio login with AI connector access enabled.** The connector requires both the login and that setting. To turn AI connector access on, contact your Clear Street representative.

2. **Add the connector.** Its marketplace listing has an "Add to Claude" link.

3. **Sign in with your existing login.** According to the listing, you use the Clear Street Studio login that you already have. Claude then sees only the accounts and data that your Studio permissions allow, and Clear Street's own services check every request against your entitlements.

4. **Ask a question.** The listing offers four example prompts, in which P&L means profit and loss:
   - "What are my largest positions across all accounts today?"
   - "Show me yesterday's filled orders in account ABC123."
   - "Summarize P&L for my entity this month."
   - "Is TSLA on the easy-to-borrow list, and what locates do I have open?"

The permission rule from step 3 applies to each of these prompts. A question about positions across all accounts, for example, can cover only the accounts that your Studio permissions let Claude see.